**I'm writing assertions for event order. Is it safe to require `status_running` before any `workflow_run.status_idle` for a given run?**

That assertion can fail on valid streams. In Claude Managed Agents (beta), reaching the session budget pauses open dynamic workflow runs, but a model request already in flight can still start a new run during that pause. Such a run might get `workflow_run.status_idle` as its very first status event, with no `workflow_run.status_running` ahead of it.

Don't cap the number of transitions either. A single run can pause and resume several times, and its `workflow_run.status_running` and `workflow_run.status_idle` events alternate as it does. Let your checks accept either event as the opener and any number of cycles afterwards.